**Carrying a channel's environment into a spin-off channel**

Suppose a team's Slack channel has an environment whose setup script installs a database client, and someone starts a public channel from it for a single piece of work. Claude Tag sessions in the new channel use the originating channel's **Environment** setting, provided the new channel has none chosen for itself. A channel dedicated to one piece of work like this is called a code channel, and the behavior applies to public ones.